**How Harvey Evaluates AI Models for Legal Work**

Harvey, a legal AI company, tests every model on BigLaw Bench, its proprietary benchmark. BigLaw Bench measures whether an AI can complete real-world legal tasks, and its outputs are graded along two dimensions. Substance includes accuracy, materiality and hallucination rates. Form covers qualities such as tone, length and formatting.

The benchmark is one part of a three-pillar evaluation process. When Harvey assessed models for its platform expansion, it ran them through BigLaw Bench, tested them in real-world product environments, and gathered unstructured assessments from both AI researchers and legal researchers.

Deep domain expertise drives this approach to model selection. Niko Grupen, Harvey's Head of Applied AI, calls the company's "secret sauce" an environment where domain experts are embedded in teams and processes. Legal researchers who are former Big Law attorneys sit beside AI researchers and engineers, and in Grupen's words, "They whiteboard together from concept, mapping legal problems to model problems."

Anthropic's case study on Harvey reports what the process found for Claude, without naming a model version. Claude earned one of the highest performance scores on BigLaw Bench, and Grupen said, "We found that Claude is one of the highest performing models on our evaluations." On complex workflows that depend on long-context reasoning, meaning reasoning across extensive documents, Claude delivered statistically significant improvements. That result, combined with Harvey's commitment to giving its customers a choice, led the company to add Claude to its platform.